Hana, a bioinformatics researcher, connects Claude Code in her terminal to an MCP server, a program that supplies tools Claude can call. One tool runs a long sequence alignment, and she wonders whether the session has to sit still until it ends.

Claude Code 2.1.319 added support for MCP tasks in the terminal. When an MCP server runs a tool call as a task, Claude Code moves it to the background right away and tells Claude the result when it finishes. The behavior depends on the server: it applies when the server runs the call as a task.

Some weeks Hana would rather have Claude Code wait for the alignment. The same release added the `CLAUDE_CODE_DISABLE_MCP_TASK_BACKGROUND` environment variable, which makes Claude Code wait for an MCP task inside its tool call instead of moving it to the background right away.